Rendering the non-empty `thinking` blocks between tool calls is how a client shows users what Claude Fable 5.2 has found and will do next, but the request must ask for that text. For progress updates plus summarized reasoning, set `thinking.display` to `"summarized"`. For only a short summary of each update, send the `thinking-display-updates-2026-08-18` header and use the beta value `"updates"`.